A maker of flat-pack sheds needs a single 200K-token assembly manual covering its whole range, and nobody is waiting on it live. The developer is choosing between Claude Haiku 5.5 and Claude Fable 5.2.

Both models have a maximum of 128K output tokens, so an ordinary Claude API request is too small. Extended output, a beta for batches, raises the ceiling to 300K on nine models: Claude Opus 5.5, Opus 5, Opus 4.8, Opus 4.7, Opus 4.6, Sonnet 5.5, Sonnet 5, Sonnet 4.6 and Haiku 5.5. Claude Fable 5.2, 5.1 and 5 and Claude Mythos 5.2, 5.1 and 5 have the 128K maximum with no batches beta ceiling listed. The manual therefore fits Claude Haiku 5.5 in a batch with the extended output beta, with `max_tokens` large enough for thinking plus the text.